Educators who want a course on using AI in classroom and school settings, ending in a graded check of what they learned, can find one on Claude Academy. Its last step is a Course Quiz with a pass mark and a completion badge for those who pass. The course that ends this way is called AI Fluency for pK–12 Educators.